API key expiration in the Claude Console is a feature for API accounts that lets a user give a key an end date. It applies to both ordinary API keys and Admin API keys, and the date is set at the moment the key is created. The reason for setting one is containment: if the key leaks, the end date limits the damage that the leak can do.